# Annotated listing: the API request a Claude subagent sends

Each turn of a subagent in Anthropic's orchestration-mode example (Claude API, Python SDK) makes the streaming call below. A subagent is a small nested agent loop, `run_subagent`, created for one subtask of the custom `Workflow` tool.

```python
with client.messages.stream(
    model=model,
    max_tokens=64000,
    system=subagent_system,
    output_config={"effort": EFFORT},
    tools=[BASH_TOOL, REPORT_TOOL],
    messages=messages,
    timeout=REQUEST_TIMEOUT_SECONDS,
) as stream:
    response = stream.get_final_message()
messages.append({"role": "assistant", "content": response.content})
```

**`system`** carries the subagent's brief:

```python
subagent_system = (
    "You are one agent in a larger parallel fan-out, assigned a single subtask. "
    "Investigate it directly, using bash to check facts rather than guessing, and finish "
    "by calling report_findings exactly once. Return findings, not narration."
)
```

The brief places the model inside a larger fan-out, tells it to check facts instead of guessing, and names the single way to finish.

**`output_config`** reuses the `EFFORT` constant of the main loop, so subagents work at the same level as the orchestrating model. The example sets `EFFORT = "xhigh"` and `MODEL = "claude-opus-5-6"`. Effort set at the top level of a request needs no beta header.

**`tools`** lists two entries. `BASH_TOOL` is `{"type": "bash_20250124", "name": "bash"}`, and `REPORT_TOOL` defines the custom `report_findings` tool. The example's bash handler has no sandbox: commands run with the permissions of the launching process.

**`timeout`** applies to this one request and is 600 seconds in the example. If the connection drops, a single subagent is affected and the rest of the run keeps moving.

**After the `with` block**, `response` holds the complete message from `stream.get_final_message()`. Its `content` is appended to `messages` as an assistant turn before the loop inspects the stop reason.